`thinking: {"type": "adaptive"}` explicitly selects adaptive thinking in a Claude API request to Claude Sonnet 5.6:

```text
thinking: {"type": "adaptive"}
```

Leaving the `thinking` field out altogether has the same result; in the C# and Go SDKs that field is named `Thinking`. For code that ran Claude Sonnet 5.5 with thinking turned off, the recommended move on Claude Sonnet 5.6, where thinking can't be disabled, is adaptive thinking at `low` effort.